**What's the command to register a Kubernetes pod in SPIRE for Claude API access?**

Create a registration entry, which maps runtime selectors to a SPIFFE ID. For pods, the usual selectors are the namespace and the Kubernetes service account. First look up the node's UID:

```bash
kubectl get node <node-name> -o jsonpath='{.metadata.uid}'
```

Substitute the result for `NODE_UID`:

```bash
spire-server entry create \
  -spiffeID spiffe://prod.example.com/ns/inference/sa/worker \
  -parentID spiffe://prod.example.com/spire/agent/k8s_psat/prod-cluster/NODE_UID \
  -selector k8s:ns:inference \
  -selector k8s:sa:worker
```

Here the selectors name namespace `inference` and service account `worker`. The `-spiffeID` value is what you later put in the `subject_prefix` of your Anthropic Workload Identity Federation (WIF) rule. Note that this `parentID` identifies one node's agent only; registering across a whole cluster takes a node alias as the parent.